**Q: Our logs show an ID beginning with `env_`. What is that in Claude Managed Agents, and which Python call produces it?**

That prefix marks an environment ID. It comes from `client.beta.environments.create`, which takes a `name` and a `config` dict and returns the environment object. A cloud environment looks like this:

```python
environment = client.beta.environments.create(
    name="my-dev-env",
    config={
        "type": "cloud",
        "networking": {"type": "limited", "allow_package_managers": True, "allow_mcp_servers": True},
    },
)
print(environment.id)  # env_...
```

Within `config`, `"type": "cloud"` selects a cloud environment and `networking` holds its network settings. You use the resulting ID when starting a session, as `environment_id=environment.id` in `client.beta.sessions.create`. Creating environments in code suits programmatic provisioning; otherwise the recommended route is version-controlled files synced with `ant apply`.